Must clicking a search box, entering a part name and pressing Enter cost three API round trips? A developer of a bicycle-parts finder assumed so and budgeted for it.

The browser use tool (`browser_toolset_20260801`) on Claude Platform allows several member tool calls in a single assistant turn, which is called a batch action. One turn can hold these three blocks, each tagged `"toolset_name": "browser"`:

- `left_click` with input `{"target": {"type": "ref", "ref": "ref_3"}}`
- `type` with input `{"text": "brake pads"}`
- `key` with input `{"text": "Enter"}`

The executor, meaning the application code that drives the browser, runs them one after another in the order they appear. Later calls usually depend on earlier ones: the text is meant for the box just clicked. The response shape matches parallel tool use, but these blocks run sequentially, not concurrently. Execution stops at the first failure, and every block still gets a result.